**Q: I've shipped several MCP tools with no annotations at all. I figured the missing flags would all just be treated as false. Is that right?**

Only half of them default to `false`. The Model Context Protocol (MCP) specification, version 2026-07-28, gives the four boolean hints in `ToolAnnotations` these defaults:

```json
{
  "readOnlyHint": false,
  "destructiveHint": true,
  "idempotentHint": false,
  "openWorldHint": true
}
```

A tool that omits them is therefore described as possibly modifying its environment, possibly making destructive updates, not idempotent (repeated calls with the same arguments may have further effects), and possibly interacting with an open world of external entities. If that misdescribes one of your tools, set the relevant properties in its `annotations` field. Note that `destructiveHint` and `idempotentHint` matter only when `readOnlyHint == false`, and that all of these values are unguaranteed hints.